**Getting MCP App edits into the running quickstart server**

Saving changes to the quickstart MCP server's JavaScript file isn't enough for them to take effect, because the process that is already running needs a restart to pick them up. This applies after wiring an MCP App, a UI shown in a Claude conversation, onto the `roll_dice` tool. Stop the old process with `Ctrl+C` in its terminal. A successful restart shows `quickstart-server listening on http://localhost:3000/mcp`. The command that produces it, run from inside the `mcp-quickstart` folder, is:

```bash
node server.mjs
```